**I graph `anthropic-ratelimit-tokens-limit` as a fixed line for our Claude API account. Good idea?** *It seemed like a constant.*

Don't count on it being one, because it doesn't always describe the same limit. This header and its two siblings, `anthropic-ratelimit-tokens-remaining` and `anthropic-ratelimit-tokens-reset`, report whichever limit is most restrictive at the moment. If you've exceeded a workspace's per-minute token limit, for instance, the headers hold that workspace limit's values.

When workspace limits don't apply, the headers return total tokens remaining, with total defined as input tokens plus output tokens. The remaining value is rounded to the nearest thousand, and the reset value is an RFC 3339 time of full replenishment. Recording `anthropic-workspace-id` next to them shows which workspace the request counted against.